**Q: I'm building a headless integration on Claude Code with my own front end. How can I answer Claude's questions to the user from my UI?**

Use a PreToolUse hook, which is able to satisfy the `AskUserQuestion` tool as of Claude Code 2.1.85. The hook does this by returning `updatedInput` alongside `permissionDecision: "allow"`. The two go together in the hook's response.

This change was made to enable headless integrations that collect answers via their own UI. Your interface gathers the user's answer, and the PreToolUse hook satisfies the `AskUserQuestion` call by returning those two fields.